# Briefing for Agencies: Windsor.ai for Social Ads

**Subject.** Windsor.ai for Social Ads is a Claude marketplace plugin from Windsor.ai for paid social campaigns. This briefing covers the parts most relevant to a team that manages advertising for several clients.

**Listing status.** The plugin appears under the Marketing and APIs categories. It carries the Verified developer tier, which the marketplace gives to plugins from developers whose identity Anthropic has verified.

**Working across clients.** Two agents are included, and they divide the work by scope. The `portfolio-analyst` agent applies one Windsor.ai review to many accounts at the same time, such as every client of an agency, and hands back one row per client or brand with flags. A single business can use it the same way across all of its brands, sites, locations or markets. The `social-ads-analyst` agent concentrates on one business or one client and is meant for performance work that takes multiple steps.

**Recurring reviews.** The `/optimization-review` command examines every connected ad account in read-only mode and closes with a numbered list of proposed changes. Windsor.ai's listing states that it can safely run as a scheduled task, since it never applies anything.

**Acting on findings.** The `/wasted-spend` command looks across all connected ad platforms for ad spend that is failing to convert. It goes on to fix what it finds, but only once the user has given approval.